**`thinking.block_binding.prefix_mismatch_behavior`**

The Claude API setting `thinking.block_binding.prefix_mismatch_behavior` decides what happens to a thinking block that fails the prefix check, the test that the system prompt, tool list and earlier messages ahead of the block are unchanged. Using it requires the beta header `thinking-binding-controls-2026-08-01`. Two values are available:

- `"error"`: the API rejects the request with a 400 error.
- `"drop_block"`: the API drops the invalid blocks.

It is relevant to multi-turn applications on Claude Fable 5.1 that send thinking blocks back with the conversation history.